A protein engineer at a small company is about to pitch a project to her director. She expects to be asked how crowded the area is, whether newer methods exist, and whether another field has tackled something similar.

The Intuition Pumps workflow, an idea-generation process in the scientific-problem-selection skill of Anthropic's Bio-Research plugin, tells Claude to turn to PubMed for questions like these. In its Literature Integration phase, Claude is to use PubMed for four jobs: assessing how general or specific the problem is, identifying relevant methodological advances, finding analogous systems or approaches in other fields, and determining the degree of competition. The reason for the phase is to make sure that an idea has appropriate scope and hasn't been thoroughly explored. The workflow's final document rates the competition as low, medium or high.